# How to Subscribe a Zoom App to Meeting Events

These steps follow "Meeting Details with Event Subscription", a use-case guide in the partner-built Zoom plugin of the anthropics/knowledge-work-plugins GitHub repository. An event subscription tells Zoom which meeting events to deliver to an app as webhooks and where to deliver them.

**Before starting.** The guide lists four prerequisites for the full integration: a Zoom app that uses OAuth or Server-to-Server OAuth, the `meeting:read` scope for the REST API, event subscriptions configured for meeting events, and an HTTPS endpoint that can receive webhooks. The steps below create the subscriptions.

**Create the subscription.** For most apps the guide recommends the Marketplace portal.

1. Go to marketplace.zoom.us and open your app.
2. Navigate to **Feature** → **Event Subscriptions**.
3. Click **Add Event Subscription**.
4. Enter a subscription name and an event notification endpoint URL. The guide's sample values are "Meeting Events" and `https://yourapp.com/webhooks/zoom`.
5. Select four events: `meeting.started`, `meeting.ended`, `meeting.participant_joined` and `meeting.participant_left`.
6. Save the subscription and activate it.

**Check the result.** The guide states that subscriptions are configured at app creation time in the portal, and that their status can be verified through the API. A request to the webhooks endpoint with a bearer token lists the app's webhook subscriptions:

```javascript
const response = await fetch(
  'https://api.zoom.us/v2/webhooks',
  {
    headers: { 'Authorization': `Bearer ${accessToken}` }
  }
);

const webhooks = await response.json();
console.log('Active webhooks:', webhooks);
```